**Comparison: What Launch Partners of the Claude Reseller Program Emphasized**

Several launch partners gave statements when Anthropic announced the reseller program for the Claude Partner Network, under which partners sell Claude to their own customers. The table compares four of them, and each claim is the partner's own.

| Partner | Country | Stated emphasis |
|---|---|---|
| NEC Corporation | Japan | Helping Japanese enterprises and public sector customers move AI into production with Claude, using systems integration and security expertise |
| Nomura Research Institute (NRI) | Japan | Valuing Claude's safety and performance since 2023 |
| LG CNS | Korea | Bringing Claude to customers across industries, focusing on agentic AI and agentic coding |
| Samsung SDS | Korea | Combining Claude with its industry expertise to help grow AI adoption in Korea |

The two Japanese partners both pointed to company-wide use. NEC said it draws on lessons from using Claude across the company as part of Client Zero, its practice of being its own first customer. NRI said it has halved document review time and that company-wide Claude Code adoption has boosted its development productivity.

The two Korean statements were mainly about plans. LG CNS named the kinds of work it will focus on, and Samsung SDS named the national market it intends to help grow.

Anthropic supplied an example of customer work as well. By its account, one launch partner took seven months to rebuild a construction company's 20-year-old project management system.